# Rollout memo: turning on 1Password for Claude for a Team or Enterprise organization

**What it is.** 1Password for Claude is a beta integration that lets Claude finish browser tasks requiring a sign-in, with 1Password filling the stored login on the page. It works with Claude Desktop on macOS and depends on Claude in Chrome. For Team and Enterprise organizations it starts out off, so the rollout has an administrator part and a user part.

**Administrator part.** An Owner or Primary Owner does the following:

1. Sign in to Claude with the Owner or Primary Owner account.
2. Open **Organization settings > Claude in Chrome** (https://claude.ai/admin-settings/browser-extension).
3. Switch on **Enable for your team**, unless it is already on.
4. Switch on **Password managers**.

**What the toggles change.** Eligible users then see the options in Claude for connecting 1Password. The toggles do not install or configure anything for them, and each person remains responsible for setting up the required apps and extensions.

**User part.** Send members this checklist:

| Category | Needed |
|---|---|
| Computer | A Mac |
| From Anthropic | Claude Desktop and Claude in Chrome |
| 1Password account | Individual, family, or business plan |
| 1Password software | The desktop app and the browser extension |

A member who has installed every item still needs the Owner's step, and a member of an organization where the Owner has enabled the integration still needs every item in the table.